Over its life, a Claude Message Batch gets submitted, checked on, and read, and sometimes it gets canceled or looked up among other batches. In Python, one method answers each need: submitting is `create`, checking status is `retrieve`, reading outputs is `results`, stopping is `cancel`, and enumerating batches is `list`. All five live together in the SDK under `client.messages.batches`.

```python
client.messages.batches.create(requests=requests)  # submit
client.messages.batches.retrieve(batch_id)         # check status
client.messages.batches.results(batch_id)          # iterate outputs
client.messages.batches.cancel(batch_id)           # cancel
client.messages.batches.list(limit=20)             # enumerate batches
```